# Reporting tool failures with `ToolError` in the Anthropic TypeScript SDK

The beta tool runner in the Anthropic TypeScript SDK, created with `anthropic.beta.messages.toolRunner(...)`, executes a tool's `run` function when the model calls that tool. When the tool fails, `run` can throw a `ToolError`, imported from `@anthropic-ai/sdk/resources/beta/messages`. The runner catches the exception and returns its content to the model as a result marked `is_error: true`. The error result can therefore carry structured content blocks and is not limited to a string message.

Two argument forms are accepted. An array of content blocks can combine an explanation with an image of what went wrong, and a plain string covers simple cases:

```ts
import { ToolError } from '@anthropic-ai/sdk/resources/beta/messages';

// Structured: text plus an image
throw new ToolError([
  { type: 'text', text: `Failed to screenshot ${input.url}: ${e.message}` },
  { type: 'image', source: { type: 'base64', data: errorScreenshot, media_type: 'image/png' } },
]);

// Simple: one string
throw new ToolError('Invalid input: URL must start with https://');
```

One exception concerns two toolsets. The browser toolset is built by subclassing `BetaAbstractBrowserToolset20260801` to drive a real browser, and the computer toolset is built by subclassing `BetaAbstractComputerToolset20260801` to drive a desktop. When a `ToolError` is thrown from either of them, only its text blocks are sent, so the explanation has to be in the text.

To inspect a run while investigating failures, read `BetaToolRunner.params`. It exposes the runner's current conversation parameters and is read-only:

```ts
console.log('Current model:', runner.params.model);
console.log('Message count:', runner.params.messages.length);
```